**Which events does a Zoom Contact Center web campaign integration use?**

Anyone writing event handling for a Zoom Contact Center campaign on the web needs the exact event names. An engagement's start and end go by `engagement_started` and `engagement_ended`, and four more events are named `open`, `close`, `show` and `hide`. Those six make up the list of Campaign SDK events given in the Contact Center Web Reference Map, a file in the contact-center skill of the Zoom plugin for Claude in Anthropic's knowledge-work-plugins repository.

```
engagement_started
engagement_ended
open
close
show
hide
```